Ten tool names beginning with `darwin_` appear in one Claude marketplace listing: `darwin_translate`, `darwin_summarise`, `darwin_sanitise`, `darwin_resize`, `darwin_rebrand`, `darwin_pdf_to_powerpoint`, `darwin_image_to_slide`, `darwin_generate_slides`, `darwin_fill_slides` and `darwin_add_slides`. These Darwin tools belong to auxi, the plugin through which Claude works in an open PowerPoint presentation and drafts new slides with Darwin.